A hardware store's chat widget runs on Claude Haiku 5.5. Questions about opening hours take longer than the developer wants, so he added "answer right away, don't deliberate" to the prompt. The reasoning token counts barely moved.

He is trying to steer adaptive thinking, in which Claude determines for each request whether to think and how much. On Claude Haiku 5.5, Claude Sonnet 5.5 and Claude Fable 5.2, a prompt doesn't reliably reduce thinking. Lowering effort, a setting with calibrated levels that steers thinking, is the way to get less on these three models.

He lowers effort, reruns the same requests, and compares `thinking_tokens` in the response's usage:

```json
{
  "usage": {
    "output_tokens": 505,
    "output_tokens_details": {
      "thinking_tokens": 163
    }
  }
}
```

He also compares latency and answer quality, since asking for less thinking can lower quality on tasks that need it.